**Lab exercise: register an AWS KMS key in the Claude Console and test it**

*Goal:* get a customer-managed encryption key (CMEK), meaning a key you own in AWS KMS, listed and verified on Claude Platform. You need the Organization Admin role, the key's ARN and a copy of its key policy. Organizations whose Console sidebar shows **Account managed by AWS** use the separate setup for Claude Platform on AWS.

**Task 1: find the list.** Open https://platform.claude.com/data-controls/retention#encryption-keys, which leads to **Encryption keys** on the Data retention page. *Hint:* if you see no such section, use the dropdown menu at the top of the page and select **Organization**.

**Task 2: start the registration.** Click **Add key**, type a **Display name**, select **AWS KMS** and click **Continue**.

**Task 3: compare IDs.** The dialog box shows a value labeled **Organization ID for the key policy**. Find the same value in this condition of your policy, where it replaces the placeholder:

```json
"Condition": {
  "StringEquals": {
    "kms:EncryptionContext:anthropic:org_uuid": ["<ORGANIZATION_UUID>"]
  }
}
```

Verification fails if the condition has been removed.

**Task 4: identify the key.** Claude refers to the key by its ARN. Paste it into **KMS key ARN** and click **Add**.

**Task 5: run the check.** Back in the **Encryption keys** list, click **Verify** next to your key.

**Expected result:** the status reads **Connected**, which means the check passed. If you get **Connection failed**, the check did not pass, and Troubleshoot CMEK lists the fixes. Each check adds four access-denied errors to CloudTrail, and those are expected.

**Stop here.** Attaching the key to a workspace is the next step, and it can't be undone. Don't rehearse this lab on Claude Enterprise, where clicking **Add** is already irreversible.